**Q: I always thought MCP's philosophy was "one way to do a thing". So surely there's a single way to deliver events?**

That is MCP's usual stance, but the Events extension departs from it on purpose. SEP-3415, the Model Context Protocol Events extension proposal created 2026-10-05, defines three delivery modes: poll (`events/poll`), push (`events/stream`) and webhook (`events/subscribe`). The reason is that the deployment topologies events have to reach are disjoint, so dropping any mode would strand a real population of servers or clients. The proposal admits the cost openly: roughly three times the specification and SDK surface, two cursor placements (a cursor is the opaque marker that lets a client resume) and two subscription lifecycles. It notes that the choice may be revisited if real deployments converge on a subset.